**`"anthropic"` and `"opentelemetry/sdk"`: the strings to require in Ruby**

`"anthropic"` is the `require` string for the Anthropic Ruby SDK, and `"opentelemetry/sdk"`, written with a slash, is the one for the OpenTelemetry SDK. A program that traces Claude API calls loads both. It then registers a tracer provider, and after that step the client can be built with a plain `Anthropic::Client.new`.

```ruby
require "anthropic"
require "opentelemetry/sdk"

OpenTelemetry::SDK.configure do |config|
  # ... add a span processor ...
end

client = Anthropic::Client.new
```